**Default UI or custom UI: two macOS Meeting SDK scenarios in the Zoom plugin**

The Zoom plugin is a partner-built Claude plugin in the GitHub repository anthropics/knowledge-work-plugins, meant for planning, building and debugging Zoom integrations. Its Meeting SDK skill contains a macOS file of high-level scenarios, `skills/meeting-sdk/macos/scenarios/high-level-scenarios.md`, which sketches three example app types: an enterprise desktop collaboration app, a media-rich custom meeting app and a training operations console. The first two take different approaches to the meeting interface.

| | Enterprise desktop collaboration app | Media-rich custom meeting app |
|---|---|---|
| Interface | Default UI embed | Custom UI |
| Stated reason | Fast rollout | Branded layout and controlled tool access |
| What it adds | Policy-based host controls | Share, annotation and immersive features |
| Operational measure | Logs meeting lifecycle and quality stats for support analytics | Keeps a default UI fallback for release safety |

The enterprise app chooses the default UI because speed of rollout matters to it. On top of that embed it places host controls driven by policy, and it records meeting lifecycle and quality statistics so that they can feed support analytics.

The media-rich app replaces the default look with a custom UI, which gives it its own branded layout and control over access to tools. Sharing, annotation and immersive features are integrated into it. The default UI does not disappear in this design: it is retained as a fallback, and the scenario gives release safety as the reason. Both apps therefore involve the default UI, the enterprise app as its main interface and the media-rich app as a reserve.